Different phrasing did not cost a generated answer its passing grade in the recorded evaluation of Anthropic's Claude Cookbook RAG (retrieval augmented generation) guide, dated July 2, 2024, and neither did extra detail consistent with the reference answer. Failures came from leaving out critical information, such as installing and configuring the AWS CLI for Amazon Bedrock setup, or from naming a step that differed in substance from the expected one. These decisions were made by the end-to-end evaluation's judge model, Claude 3.5 Sonnet.